`/anthropic/v1/messages` is the path of the Messages API on `bedrock-mantle`, the Amazon Bedrock endpoint that serves Claude in Amazon Bedrock. The host carries the AWS region, so the full pattern is `https://bedrock-mantle.{region}.api.aws/anthropic/v1/messages`. In `us-east-1`, the address becomes:

```
https://bedrock-mantle.us-east-1.api.aws/anthropic/v1/messages
```

A request body sent to this path has the same shape as one sent to the Claude API. Streamed responses use standard SSE (server-sent events).